**Predicting an EKS token's subject from the manifests**

Knowing a pod's namespace and service account name is enough to work out the subject of its projected token for Claude API Workload Identity Federation. Kubernetes joins them with colons after `system:serviceaccount`, so account `inference-worker` in namespace `inference` yields `system:serviceaccount:inference:inference-worker`. The JWT also includes `iss`, `exp`, `iat`, `jti`, the array `"aud": ["https://api.anthropic.com"]`, and a `kubernetes.io` object with `namespace` and `serviceaccount` (`name`, `uid`). The colon-joined identity is the `sub` claim.